Escalation must come before a dismissal goes ahead, never after it, whenever even one high-risk flag (a listed warning sign such as whistleblowing or thin documentation) is triggered. Claude is directed to follow the escalation table kept in the employment-legal plugin's CLAUDE.md configuration and to hold off until sign-off is given. The instruction reads "escalate per table, don't proceed without sign-off," and it belongs to the termination-review skill in Anthropic's GitHub repository anthropics/claude-for-legal.